**Q: Export formats for Claude 3D Builds?**

There are three: STL, 3MF, and STEP. Claude 3D Builds, the beta feature Anthropic announced on Dec 21, 2026 for designing 3D models in Claude, pairs each format with a purpose. STL and 3MF files are the exports for 3D printing, and you can choose either one. A STEP file is the export for other CAD software. Someone sending a finished part to a printer would therefore pick STL or 3MF, while someone who wants to open the design in a separate CAD program would pick STEP. Exporting is part of the feature's "Build it" step.